Re-grading the baseline in place is the repair used when an eval for a Claude-powered app proves to have a wrong rubric or wrong ground truth. First the rubric or expected value is corrected. Then the judge, the grader that scores outputs, runs again over the transcripts already stored from the baseline. The model under test does not need to be re-run. All of this happens before round 1 of hill-climbing, the loop of editing the app and re-scoring it.